**Why can't I pre-approve a tool call by putting `user.tool_confirmation` in `initial_events`?**

At creation time the agent has not taken a turn, so there is nothing for that event to answer. Claude Managed Agents processes a session's `initial_events` list as the session is created, and it rejects all three tool-result kinds for that reason: `user.tool_confirmation`, `user.tool_result` and `user.custom_tool_result`. It also rejects `user.interrupt`, since no turn exists that could be stopped. The only types accepted in the list are `user.message` and `user.define_outcome`. Confirmations and custom tool results come into play later, for instance when a session goes `idle` because it is blocked waiting for a `user.tool_confirmation` or a `user.custom_tool_result`.